`between_tools` is the lowest thinking setting Claude Sonnet 5.5 offers, and it runs the model without up-front thinking. Send it on the Claude API like this:

```json
{"thinking": {"type": "between_tools"}}
```

Integrations that currently have thinking off should move to it. The setting is accepted at `high` effort or below, and a request that combines it with `xhigh` or `max` effort returns a 400 error.